**A pull request adds a "no thinking" toggle for Claude Opus 5.5**

*I'm reviewing a junior's change that adds a settings checkbox to skip Claude's reasoning step. Our backend calls `claude-opus-5-5`. Should I approve it?*

Send it back, because that checkbox has nothing to control. Claude Opus 5.5 uses adaptive thinking, a mode in which the model decides how much to think, and on this model it is always on. There is no way to disable it.

What your app can expose is depth. The effort parameter steers how deeply Claude Opus 5.5 thinks, so a setting wired to effort would do real work. If nobody sets it, Claude API requests to Claude Opus 5.5 use the default effort, `medium`.